**What about the Inference hooks endpoint URL is fixed, and what do I get to pick?**

You pick the path. Anthropic posts to the whole URL your administrator configures and adds no fixed suffix, so any route that suits your AI security server (the service returning allow or deny verdicts) is fine.

The rest is fixed:

- The scheme is `https://` and the port is 443.
- The certificate must validate against the public CA trust store.
- The URL must be the final destination, and the server must respond without redirects.

If your application listens on another port, such as 8000, a TLS-terminating reverse proxy on a host you control can sit in front of it. Inference hooks are available only to Claude Enterprise organizations.